**Q: We're on Claude Enterprise. Is there an API that shows how many tokens our organization used over time?**

There is. The Claude API endpoint Get Token Usage Over Time, `GET https://api.anthropic.com/v1/organizations/analytics/usage_report`, returns your organization's token usage in time buckets of a minute, an hour or a day. It is available to organizations on a Claude Enterprise plan, and your API key needs the `read:analytics` scope.

Before you build on it, know that it is one of the legacy Claude Enterprise usage and cost reports. For a new integration, call `GET /v1/organizations/analytics/usage` in the Usage and Cost Analytics API instead.